SDK Architecture Pattern, found at `concepts/sdk-architecture-pattern.md`, is a concept document in the `zoom-meeting-sdk-windows` skill of the partner-built Zoom plugin. According to the skill, it is the fastest way to understand how the Zoom Windows Meeting SDK, a native C++ SDK for embedding Zoom meetings in Windows desktop applications, fits together. The skill tells developers to read this document first if they are debugging custom UI or event flow issues.